At a game studio that moderates player chat with Claude, a developer drafts the name `Studio_Google_Archive` for the bucket that will hold the workspace's Sealed Safety Data. A colleague suggests reusing an existing bucket instead. Neither idea fits.

Customer-owned storage, part of Enterprise Frontier Safeguards (beta), keeps that data in your own cloud account. When you register a Google Cloud Storage bucket through the Admin API, `provider_config.bucket_name` has to be a new name, since the Terraform file from the Claude Console creates the bucket.

The name must also follow these rules:

- It is 3 to 63 characters long.
- It uses only lowercase letters, digits, and hyphens.
- Its first and last characters are letters or digits.
- It doesn't begin with `goog` and doesn't contain `google`.

The draft has capitals and underscores, and lowercasing it would leave `google` inside. A name like `acme-claude-retention` passes.